**Connecting Claude Code to the rest of an engineering toolchain**

*Q: Our team is sizing up Claude Code, and I've been asked whether it will fit with everything else we run: the build pipeline, source control, and our monitoring tools. Can it talk to those, or is it a standalone thing?*

Claude Code can integrate with all three categories: CI/CD, version control and observability platforms. On the CI/CD side, Claude Code integrates with GitHub Actions. For version control, it supports git operations. Beyond those two, Claude Code can connect to various platforms via MCP servers, where MCP is an open standard that Claude Code uses for such connections. For your monitoring tools, MCP servers are the route to look into.